**Office agents via a gateway: which attribute pulls one sitting's worth of spans out of the collector?**

Filter on `session.id`. When you reconstruct Office agents activity in a direct provider deployment (a gateway, Amazon Bedrock, or Google Vertex AI), filtering the OpenTelemetry spans in your custom collector by `session.id` isolates one continuous add-in session.

It is the first step in this mode, because the add-in has no Claude.ai user identity there and you can't filter by `user.email` or `user.account_uuid`. The session ID doesn't tell you who the user was. For that, correlate the isolated session against your identity provider's logs, such as your gateway access logs.